Before a risk team at an asset manager adds a liquidity tool to Claude, the developer who supports them is asked two practical questions: what comes in the package, and where do its calculations run?

For the Pyvar Liquidity Risk plugin, the Claude marketplace listing answers both under "What's included". The plugin contains exactly one item, marked as a Skill and named `pyvar-liquidity-risk`. That skill runs pyvar's 40 liquidity-risk functions, and it runs them on the live pyvar.com API, the programming interface of pyvar's site.

The developer can therefore tell the team that one skill covers all 40 functions and that they run on pyvar's API. The skill's description opens with the same statement: "Run pyvar's 40 liquidity-risk functions on the live pyvar.com API". The plugin is added through the listing's Add to Claude button.